Nadia hands a long migration to Claude Code before leaving for the evening. She wants to return to saved work, to know where it is, and to have her repository's git conventions respected.

Background sessions suit this, given what Claude Code 2.1.221 (August 4, 2026) changed about them. From that release, background sessions were set to:

- commit and push to preserve work
- open a draft PR only when the task calls for one
- follow the git instructions in CLAUDE.md
- always end by reporting where the work lives

Nadia therefore writes her branch and commit conventions in CLAUDE.md, the instructions file Claude Code uses. A draft PR is not automatic, so she makes it part of the task when she wants one. In the morning, the session's final report tells her where to look.